**After a failed Compliance API project delete, is the project left half-deleted? Mine is in the new projects experience and came back 409.**

The request that returned the 409 deleted nothing. However, sessions that an earlier request for the same project deleted stay deleted.

For a project in the new projects experience, `DELETE /v1/compliance/apps/projects/{project_id}` reports that "it has sessions attached to it that this API cannot delete" for any of these causes:

- The project holds a session the endpoint cannot delete, such as a thread connected to the owner's computer, or a thread session that another user owns or started.
- A chat is connected to the owner's computer.
- The project has more than 5,000 sessions.